By habit, the upload helper at a sports-statistics startup encrypts everything with the team's general-purpose KMS key. A developer intends to reuse it for sending answers to review cases.

In an Amazon S3 bucket for Enterprise Frontier Safeguards (EFS) on Claude Platform, those answers are called responses, and they belong under `review-responses/`. They must be written with the bucket's default encryption, which uses the KMS key that the CloudFormation stack created. Anthropic cannot read a response encrypted under another KMS key, so the helper must stop specifying its own key for these uploads.

Whoever writes responses needs more than the permissions for reading review files. Their own IAM policy must also allow `s3:PutObject` on `review-responses/*`, together with `kms:GenerateDataKey` and `kms:Decrypt` on the bucket's key. These grants go in the user's policy, not in the stack's bucket policy or key policy.